**Diagnosing a bucket that won't attach**

Work from the symptom when the Admin API rejects your Enterprise Frontier Safeguards (EFS, in beta) Google Cloud Storage bucket. A missing activation, or an `external_storage_id` outside your organization's External Storage records, gives `storage_not_attachable`: activate or correct the ID, then retry, and take any other stated reason to your account team. Unequal user profiles (bucket and workspace must match, or both have none) give `storage_profile_mismatch`, whose `message` says what to do. Entries in `error.details.failed_checks` accompany `storage_verification_failed`. In that last case, as with a refused Claude Console save, ask your Anthropic account team before registering or connecting a different bucket.